**"Method Not Found" when fetching a finished report**

After migrating his newsroom's fact-checking client to Model Context Protocol (MCP) version `2026-06-30`, Omar sees the last step of each long job fail. The client calls `tasks/result` to collect the output and gets error `-32601`.

This is the required response. The client now declares the Tasks extension, `io.modelcontextprotocol/tasks`, which lets a server answer `tools/call` with a handle to poll. SEP-2663 (created 2026-04-27, Final) removed `tasks/result`, a method of the `2025-11-25` experimental tasks feature, and clients calling it under the extension MUST receive `-32601` (Method Not Found).

Omar should delete that call and poll with `tasks/get`. The extension's `Task` shape carries the task status and the final result or error. `tasks/result` remains valid only in the legacy flow, which is version `2025-11-25` with the `tasks.*` capability.